**We fixed a mistake in our documentation subagent's system prompt and saved it as version 2. What's left to do so that the lead agent uses the fix?**

Update the lead agent too. In Claude Managed Agents (beta), a lead agent stays pinned to the subagent versions that were resolved when it was created or updated, so changing only the documentation agent's definition leaves the lead on the old version. Send an update whose `subagents.predefined_agents` list references the new version, with an entry like this:

```json
{ "type": "agent", "id": "agent_01Lm4cV8yQ2tNs7XbKdR5h", "version": 2 }
```

An entry without `version` also works, since it gets pinned to the latest version when an update sends the list. The list must be part of the update, because an update that omits it keeps the versions already pinned.